To keep requests lean, the developer of a podcast show-notes generator offers Claude the ability to open a web page only on turns where the host mentions a URL. Long editing sessions then keep missing the cache.

That ability is the web fetch tool on the Claude API, and switching it per turn works against prompt caching, which lets a request read an unchanged prefix from cache instead of reprocessing it. Turning web fetch on or off invalidates two levels: the system cache and the messages cache. Toggling web search has the identical effect.

Leaving web fetch in one state for the whole session removes this source of misses. It also works well with caching while enabled: if the request has at least one `cache_control` marker, the API automatically places a breakpoint on the fetch result before the agentic loop's next iteration, always with the default 5-minute TTL.